**I've been running the employment-legal plugin from Claude for Legal for a while, and now and then a skill mentions that it relied on a default. My understanding is that I can just tell a skill our actual position without redoing setup. Is that right?**

Yes. The skills of the employment-legal plugin tell you when an output used a default that you should tune, and telling a skill to record a new position is one of three ways to update your practice profile, the file that holds your configuration. A second way is to re-run setup, which is the cold-start interview:

```
/employment-legal:cold-start-interview
```

The third is to edit the profile file directly at `~/.claude/plugins/config/claude-for-legal/employment-legal/CLAUDE.md`.